Three versions of Claude Fable are being trialed side by side by a language-learning startup, which measures all 200 of its lesson prompts separately against each version every night. The results keep coming out identical.

They match by design. Claude Fable 5.2, Claude Mythos 5.2, Claude Fable 5.1, Claude Mythos 5.1, Claude Fable 5, and Claude Mythos 5 share one tokenizer, the component that splits text into tokens. It is the tokenizer introduced with Claude Opus 4.7, so a prompt counts the same on all six models.

One call per prompt to the Claude API's token counting endpoint, for example with `model="claude-fable-5-1"`, therefore serves the whole trial. The figure does not carry over to models before Claude Opus 4.7, because these six count roughly 30 percent higher, with the exact increase depending on the content.